**Two missing pieces behind a one-day reminder**

Scheduling a notification relative to the present moment requires a starting time to count from and a way to create the notification. Claude without custom tools has neither: the exact current time is unknown to it, and it cannot set reminders by itself. This is why even a short request like "set a reminder for 24 hours from now" causes trouble, as the reminder project in the Claude Academy course "Claude with Google Cloud's Vertex AI" points out.